**Keeping win rate comparable across rounds**

A win rate reports how a variant fares against a baseline under a pairwise judge, and it keeps one meaning only while the baseline outputs stay the same. If a Claude app's eval produces new baseline outputs each round, the number shifts in meaning with no warning. Anyone planning to hillclimb, iterating over variants on the same eval, therefore writes the baseline outputs to files such as `baseline/ref/<id>.html` a single time and judges all new outputs against them. These files are the fixed reference.